**On-call runbook: a Claude Managed Agents session has gone quiet**

Use this runbook when a session stops producing work before its task is finished.

1. **Read the stop reason.** The value `budget_reached` means the session spent up to its budget, a hard cap on spend that Claude Managed Agents introduced on August 7, 2026. The session paused instead of starting new model requests.

2. **Find where the cap came from.** A budget can be set on the session itself. A deployment accepts the same budget and applies it to each session it starts, so check there as well.

3. **Check the unit.** The amount is in cents. Someone who typed "20" intending twenty dollars set a cap of $0.20; twenty dollars is "2000".

4. **Judge whether the cap is realistic.** Spend is priced at public list rates. Claude Opus 5 launched on July 24, 2026, at $5 / $25 USD per MTok (million tokens), matching Claude Opus 4.8, so $20 corresponds to 800,000 output tokens before any input is counted. At Claude Sonnet 5's $2 / $10, the same sum corresponds to 2 million output tokens. That rate became the standard price on August 10, 2026, when Anthropic said the rise to $3 / $15 planned for September 1, 2026, would not occur. Cache reads are priced differently for each model, so look them up individually.

5. **Confirm whose work it is.** If you are unsure which workspace your credential belongs to, read the `anthropic-workspace-id` header on a Claude API response. Added on August 11, 2026, it holds the `wrkspc_`-prefixed ID that the API key or access token resolved to, the default workspace included.

6. **Resume.** Change the budget or remove it; either action resumes the session.